**Q: Okay, I've got an MCP server running and I know that it has tools. How does my client find out which ones before it tries calling anything?**

Send a `tools/list` request. In Model Context Protocol (MCP) version `2026-07-28`, it needs only the standard `_meta` fields in `params`:

```json
{
  "jsonrpc": "2.0",
  "id": 2,
  "method": "tools/list",
  "params": {
    "_meta": {
      "io.modelcontextprotocol/protocolVersion": "2026-07-28",
      "io.modelcontextprotocol/clientInfo": {
        "name": "example-client",
        "version": "1.0.0"
      },
      "io.modelcontextprotocol/clientCapabilities": {
        "elicitation": {}
      }
    }
  }
}
```

An example result holds `"resultType": "complete"` and a `tools` array in which each entry has `name`, `title`, `description` and `inputSchema`. It also carries `"ttlMs": 300000`, a freshness hint in milliseconds that allows five minutes of caching, `"cacheScope": "public"`, which indicates who may reuse the response, and `io.modelcontextprotocol/serverInfo` in `_meta`.